**Steadybit connector: permissions**

The Steadybit connector acts as the user when Claude works with the Steadybit chaos engineering platform. Everything Claude sees through it is scoped to the user's own permissions. Three limits apply: the user's teams, the environments of those teams, and the actions those teams may run. In the words of the marketplace listing, "the connector acts as you."